**When Block benchmarks models, does it treat effort level as a simple dial from less to more?**

No. Bradley Axen, Block's Head of AI Capabilities, said in an October 2026 interview with Anthropic that he doesn't think of effort levels as a spectrum you walk along. He almost feels that a model at xhigh effort is a different model from the same one at medium, and he said Claude Fable 5 on low might just be better than another model on xhigh. So he pictures models and effort levels together as a bigger grid to optimize against. In practice, for every use case that Block benchmarks, it checks not only every model but every effort level of every model.